# Troubleshooting: web search returns nothing in Claude Managed Agents

**Symptom.** An agent in Claude Managed Agents (beta) has web search and web fetch enabled through the prebuilt `agent_toolset_20260401` toolset. Code in its sandbox reaches package registries without trouble, yet searches yield no results and fetches yield no pages.

**Where to look.** Check the environment, the resource that defines the sandbox where the agent runs. This cloud environment, created with the Anthropic Python SDK, reproduces the symptom:

```python
from anthropic import Anthropic

client = Anthropic()

environment = client.beta.environments.create(
    name="quickstart-env",
    config={
        "type": "cloud",
        "networking": {"type": "limited", "allow_package_managers": True},
    },
)
```

**Cause.** Two separate settings matter under `limited` networking. With `allow_package_managers` set to true, code running in the sandbox can reach public package registries and code hosts, which explains why package access works. Web search and web fetch execute outside the sandbox, but the `allowed_hosts` list still covers them. The environment above lists no hosts, so both tools return empty.

**Fix when the agent needs the web.** Add the hosts that the agent uses to `allowed_hosts`. Java and PHP spell the field `allowedHosts`, and C# and Go spell it `AllowedHosts`.

**Fix when the agent does not need the web.** Switch the two tools off, since an agent should be given only the tools that it needs. The toolset entry in the agent's `tools` accepts a `configs` list for this purpose:

```python
{
    "type": "agent_toolset_20260401",
    "configs": [
        {"name": "web_search", "enabled": False},
        {"name": "web_fetch", "enabled": False},
    ],
}
```

**Scope.** This entry's example uses `"type": "cloud"`, an Anthropic-managed sandbox. The other kind of environment is a self-hosted sandbox, in which tools run on your own infrastructure.